Kenji, a QA tester, sees that the editing tool on his team's Python Model Context Protocol (MCP) server reports success. He isn't satisfied, because a success message alone doesn't show him the changed text.

The MCP Inspector, the browser-based tester included in the Python MCP SDK and launched with `mcp dev mcp_server.py`, lets him run several tools in sequence to verify that they work together. Kenji first runs `edit_document` with `doc_id` set to "deposition.md", `old_str` set to "This" and `new_str` set to "A report". He then runs `read_doc_contents` with the same document ID. If the edit was applied, the returned text begins "A report deposition covers". The button for each run is "Execute Tool" in Inspector version 2, which `mcp dev` now starts and which needs Node.js 22.19 or later, or "Run Tool" in version 1.